**No headers_wo in my generated telemetry destination config**

*After importing an `anthropic_beta_telemetry_destination`, I can't find our observability vendor's API key header anywhere in the generated HCL. Did the import drop it? I want Terraform to own that value.*

The import dropped nothing. The destination keeps the request headers that it sends to your observability platform, including that platform's API key. The generated configuration lacks `headers_wo`, the argument that holds those headers, because the API never returns the header values.

To manage the headers with the Anthropic Terraform provider, set two arguments on the resource: `headers_wo` with the headers, and a new `headers_wo_version`. Both changes have to go into the same apply.